Some architecture knowledge does not show up clearly when reading code, such as the fact that one module needs another initialized before it, or that the order of imports matters in a particular file. Writing these package relationships into CLAUDE.md passes them on to future Claude sessions. An `auth` module that depends on `crypto` being initialized first is one example used to make the point in the CLAUDE.md Update Guidelines, which belong to the claude-md-improver skill in Anthropic's claude-plugins-official repository.